The cim-builder skill belongs to the Investment Banking plugin in Anthropic's anthropics/financial-services GitHub repository. It structures and drafts a Confidential Information Memorandum (CIM) for sell-side M&A processes, taking information about a company and organizing it into a professional, investor-ready document with consistent formatting and narrative flow. The same plugin provides a command for drafting a CIM:

```
/cim [company]
```